**Why a custodian's household total carries a caveat**

A household total built from custodian data can be partial, since it reflects only the accounts that custodian holds. An advisor reading a portfolio review therefore needs to see that limit next to each total, along with the as-of date of each figure. Custodians also record accounts and owners without grouping them into households, so the household's accounts must be found before any other data is pulled. These requirements are written into the portfolio-rebalance-review skill of Anthropic's Claude for Financial Advisors plugin, which points Claude to `partials/rules/account-only-systems.md` for the account lookup.